A company whose customers all hold their own key and bucket has less to do when it prepares to offer Enterprise Frontier Safeguards (EFS) on Claude Platform: it neither connects a bucket nor creates the EFS workspace, which are steps 3 and 4. Since ownership of the key and bucket shapes those two steps, deciding it up front is a prerequisite, known as choosing a path.